# Letter to a New Teammate Taking Over Our Claude Trip-Planning Agent

Welcome. You are inheriting a web agent written with the Claude TypeScript SDK. It streams replies into the page and calls tools along the way. Here are four things I wish I had known at the start.

First, the overall shape has a name. An agentic loop is one in which Claude asks for a tool, our code runs it, and the conversation continues. When such a loop also streams, the SDK pattern to follow is the Streaming Manual Loop: `stream()` and `finalMessage()` combined with a tool-use loop. `stream()` delivers a turn as it is generated, and `finalMessage()` hands the loop the whole `Anthropic.Message` for that turn.

Second, you may be tempted to write an "await the end of the stream" utility by putting `.on()` listeners inside `new Promise()`. Please don't. I did, and then learned that `finalMessage()` already covers every completion, error and abort state on its own. Await it and skip the wrapper.

Third, text on the screen is not proof of a finished reply. A stream can be interrupted, and then we may be holding incomplete content, such as an itinerary that stops halfway through the second day. The application has to handle that partial response. Our choice was to label it as unfinished in the page rather than save it as a plan.

Fourth, be gentle with the browser. Updating the page for every single token can lead to excessive DOM updates, so consider collecting a few tokens before each render. We do, and we make sure that whatever remains in the buffer is drawn when the turn ends.

Good luck with the agent.